**Three stages of hosting for Anthropic's agent service**

Three steps led to customers being able to run Anthropic's whole agent service themselves. At launch, Anthropic ran all of the infrastructure as a hosted service on the Claude Platform. Next, teams whose code had to remain in their own environment got the option of hosting the sandboxes, the places where agent code executes. The third step, a private beta in November 2026, extended self-hosting to the entire service and is called self-hosted Claude Managed Agents.